A telecom's knowledge team wants to index what connectors returned to Claude during cloud sessions. Their indexer keeps only the opening part of each tool result, which is often just a path and a teaser.

The fuller text is usually at the end. In some organizations a connector result gets saved to a file, and the `tool_result` block in the Compliance API remote session transcript then holds the file's path and a short preview. It closes with one or more `text` entries in this form:

```text
[Text from file <path>]
(saved text)
```

The indexer should read the whole block and gather every such entry, since there may be several. It also needs a fallback to the preview, because the entries can be missing, for example when the result was too long to show in the conversation. The endpoint is limited to Claude Enterprise organizations, and local session transcripts lack these entries.